**Q: My understanding is that Claude Code's line count reflects code that developers actually took and used. Correct? And what does the accept rate tell me?**

Correct. Activity Metrics, the productivity metrics tracking built into Claude Code, includes an insight called "lines of code accepted." It tracks the actual code volume that developers are accepting and using from Claude Code. A separate insight, "suggestion accept rate," helps you understand how well Claude Code's suggestions align with your team's needs. The first measures the amount of code taken up, while the second speaks to the fit between the suggestions and what the team needs. Anthropic describes both in its guide "Scaling agentic coding across your organization," in the chapter on measuring ROI.